**How to Get Consistent, Complete Numbers with the Whatagraph Marketing Plugin**

Whatagraph Marketing is a Claude marketplace plugin whose Whatagraph connector connects to `mcp.whatagraph.com`. Three of its included items deal with a client's numbers. The order below is one sensible way to combine them, and the capabilities are those the plugin's listing describes.

1. **Build one view with `client-setup`.** This item sets up a single view of a client's marketing in Whatagraph so that every answer uses the same numbers. It rolls many ad accounts into one source and places spend next to revenue or leads. It also defines ROAS (return on ad spend), CPA (cost per acquisition) or CPL (cost per lead) once.

2. **Fill the gaps with `add-missing-data`.** Some spend, revenue, leads or plans live outside the connected ad platforms. This item brings them into Whatagraph so that totals cover the whole budget. The spend it names includes TV, radio, print, influencer, affiliate and retail media.

3. **Measure progress with `budget-pacing`.** Pacing means comparing how much has been spent with how much was planned. This item works across clients, channels and campaigns and gives three things: spend to date against plan, projected spend at month-end or flight-end (a flight being a campaign's scheduled run), and the daily spend needed to land on budget.

Consider a client that runs several ad accounts and also buys radio. `client-setup` rolls the ad accounts into one source, `add-missing-data` brings in the radio spend, and `budget-pacing` shows spend against plan.